**Choices that are hard to reverse in EFS setup on Google Cloud**

Some decisions in setting up Enterprise Frontier Safeguards (EFS) stay fixed once made. The ones below concern platforms, the companies that serve Claude to their own end customers, on Claude models on Google Cloud (Google managed), where EFS is in beta.

**Which organization a project is linked to.** Linking takes place in the Verification Portal at portal.anthropic.com: **Linked accounts**, then **Link account**, then **Google Cloud** and the project ID. The portal shows gcloud commands to run, after which you click **I've granted access**, select **Customer use**, and click **Verify**. Self-service unlinking does not exist, so confirm the Anthropic organization you are signed in to before you begin. If a different Anthropic organization of yours uses the project, ask your account team before linking.

**Which projects take part.** Buckets and the encryption key may share the project that calls Claude or sit elsewhere, and every project involved needs a link. Avoid any project that already carries production traffic, because setup can cause its requests to be refused.

**Where a bucket lives.** A bucket's location cannot be edited later, and you do not pick it freely. A region is a group of endpoints, and each region you use needs a bucket of its own in a set location:

| Endpoints you call | Region | Required location |
| --- | --- | --- |
| US multi-region | `us` | `us-west3` |
| EU multi-region | `eu` | `europe-west4` |
| Global | `global` | `us-east4` |

Both `us` and `global` have US locations, but they differ, and a platform that uses both regions creates two buckets. Regional endpoints require asking the account team first. Batch prediction is not covered by EFS.

**What a bucket is called.** The name must be unique globally and cannot be changed after creation.